An MCP App view in Claude may make its own requests and load its own assets, in addition to showing a website in an `<iframe>`. These two kinds of loading are declared separately. The embedded website's origin goes in `frameDomains`. For the requests and assets that belong to the view itself, the developer declares the other fields of `_meta.ui.csp`.